**Where do I find the client ID and redirect URI for my Linked billing integration?**

I copied Anthropic's sample code, and it already has values filled in for both. Can I leave those as they are?

**Answer:** Replace them. The client ID and redirect URI in the Linked billing samples stand in for your app's own values. Both come from the same place: your OAuth app's page in the Claude Console. Open that page, copy your app's client ID and redirect URI, and put them wherever the sample's values appear. This applies to every kind of sample for Linked billing, the beta Claude API feature that bills requests to a customer's Claude organization.